**Q: One of our accounts never reconciles cleanly because our register system doesn't hook up to anything, so our bookkeeper fixes it by hand every month. Can Claude for Small Business help with that?**

It can, in two steps within the month-end close (`/close-month`) in Anthropic's Claude for Small Business. If your POS (point-of-sale) system has no connector, ask "connect my POS" or type `/build-connector`. Claude then reaches the system through Zapier or builds a connector for it.

For the manual fix, ask "make this part of the close" or type `/build-agent`. The adjustment your bookkeeper makes by hand becomes a saved step in next month's close.